The financial model Claude built in a biotech due-diligence example is a downloadable .xlsx file, `meridian-therapeutics-pipeline-model.xlsx`. Changing any assumption in it automatically recalculates pipeline NPV (net present value) and the dilution scenarios. A companion interactive dashboard lets the user toggle between scenarios and adjust probability of success, peak sales, discount rate and timeline delay while the valuation updates. Per-share estimates are not fixed: they depend on the user's discount rate, probability weights and dilution assumptions.